When a request to Claude fails in a concert-ticketing help chat, the Python exception escapes and takes the chat screen down with it.

Anthropic's customer support chatbot example shows a simple pattern for the Claude API. Its `generate_message` method catches the exception and returns a dictionary describing it. `MODEL` (`"claude-opus-5-6"`), `IDENTITY` (the system prompt) and `TOOLS` (tool definitions) come from configuration.

```python
try:
    response = self.anthropic.messages.create(
        model=MODEL,
        system=IDENTITY,
        max_tokens=max_tokens,
        messages=messages,
        tools=TOOLS,
    )
    return response
except Exception as e:
    return {"error": str(e)}
```

The calling method, `process_user_input`, tests the returned value before reading any content:

```python
if "error" in response_message:
    return f"An error occurred: {response_message['error']}"
```

A turn that uses a tool involves two API calls, so the check appears twice: after the initial request and after the follow-up that carries the tool result. Either failure gives the ticketing interface a string to display.